**Q: We have an old system that would take years to migrate. A colleague told me an agentic coding tool could do it without us needing to review or test much. True?**

Your colleague is mistaken about the review and testing. Anthropic's article "How to scale agentic coding across your engineering organization" does say that development teams use agentic coding tools to help migrate older codebases to current platforms, and that projects that might have taken years can move faster. It attaches a condition, though: these projects still require careful oversight and testing to preserve business logic correctly. The article calls this application legacy system modernization and lists it among the common uses of agentic coding tools, which understand broader context and handle multi-step tasks.